**Q: New to compliance logs here. If a developer edits or wipes their private Claude Code memory that syncs to Anthropic, does that show up anywhere?**

It shows up in the Compliance API activity feed (`GET /v1/compliance/activities`) as `claude_code_user_memory_updated`, whose object name is `ClaudeCodeUserMemoryUpdated`. The activity means that a user's synced private Claude Code memory was updated or deleted on Anthropic servers. The counts are measured in memory file paths: `keys_written_count` tells you how many paths were created or updated, and `keys_deleted_count` tells you how many were removed. To spot a complete wipe, check `deleted_all`, which is true when the user's entire synced memory for that scope was deleted in one request. Shared team memory is a different activity type, `claude_code_team_memory_updated`.